# Blocking long-term bearer tokens in Amazon Bedrock

A bearer token, which AWS calls an Amazon Bedrock API key, lets software call Claude in Amazon Bedrock without signing requests. Tokens are either short-term or long-term. A long-term token lasts until its expiration date and never expires if it has none. An administrator can stop IAM users from calling Amazon Bedrock with the long-term type.

## Two endpoints, two statements

One token is valid on both Amazon Bedrock endpoints, and each endpoint defines its own IAM action and condition key. The policy therefore contains one Deny statement per endpoint:

| Endpoint | Action to deny | Condition key |
| --- | --- | --- |
| `bedrock-mantle` | `bedrock-mantle:CallWithBearerToken` | `bedrock-mantle:bearerTokenType` |
| `bedrock-runtime` | `bedrock:CallWithBearerToken` | `bedrock:bearerTokenType` |

Both statements are completed in the same way. `Resource` is `*`, and a `StringEquals` condition requires the endpoint's condition key to equal `LONG_TERM`.

## The attachment point sets the reach

Attached to a single IAM user, the policy blocks that user's tokens and no others. This leaves a gap, because the Amazon Bedrock console creates a new IAM user for every long-term token. A token generated there later belongs to a user that the policy does not cover.

Attached to a member account in AWS Organizations as a service control policy (SCP), the policy blocks the tokens of every IAM user in that account. Users created afterward are included.

## What the policy leaves alone

The Deny statements govern calls made with a long-term token. They do not stop anyone from generating one. Generation is controlled by separate policies, which the Amazon Bedrock User Guide covers under "Control permissions for generating and using Amazon Bedrock API keys."